For documents that become Claude Docs, the `k12-lesson-plan-creation` skill tells Claude to make the lesson plan first and to title each Doc with the lesson and the document's name. Everything from that document in `lesson.json`, the lesson content file, goes into the Doc in the same order; a phase heading keeps its minutes, and a `number_line` goes in as a picture. Claude reads the first Doc back before writing the rest. If a Doc can't be created, that document becomes Design pages instead, and Docs aren't mentioned to the teacher.